The **Claude's connectors** tab in Claude Tag applies a broad default to the first credential added for a service such as Stripe: it is on in every workspace and channel as soon as it is saved. An admin who wants the Stripe connector to have narrower reach should check where a new connector applies before clicking **Connect**, since that click saves the connector.